**Where to change a group's members in Claude Enterprise**

The place to add or remove a group member in Claude Enterprise depends on where the group came from. If it was pulled in from the identity provider, make the change in the identity provider; this is a SCIM group. If an admin built it in Claude, edit it in organization settings; this is a manual group. There's no need to pick just one approach, because custom roles accept both types and the two work side by side.